**Write-access fields inside `github_access_changes`**

`github_access_changes` belongs to `ccr_agent_proxy_profile_updated`, the Activity Feed event for a changed Claude Tag Bundle. It contains one item for every GitHub organization whose access changed. For write access, an item includes:

* `repos_added`, `repos_removed`: names of repositories that gained or lost it
* `repo_ids_added`, `repo_ids_removed`: the GitHub IDs of those repositories
* `repos_truncated`: `true` when a long list was cut

Names can be out of date, so depend on the IDs. The Claude Tag API is in beta, for Claude Enterprise organizations only.